Choosing "Exempt the tunnel client" keeps a Claude Enterprise MCP tunnel's connect token hidden from a forward proxy that intercepts TLS. The choice has two costs. First, two hostnames need an exemption from inspection. Second, the exempt connections carry no Tenant Restrictions header, which means that Tenant Restrictions don't apply to them. The proxy continues to see the setup component's requests and its setup token.